A QA engineer at a health-and-fitness app company needs a realistic test fixture. Her dashboard shows asks for higher spending caps, and she wants sample data for one that has already been granted.

The example response of Get Spend Limit Increase Request, the Claude API's beta organization endpoint for retrieving one spend limit increase request, shows exactly such a case. This excerpt has the values she needs:

```json
{
  "created_at": "2019-12-27T18:11:19.117Z",
  "period": "daily",
  "resolution": {
    "type": "decision"
  },
  "resolved_at": "2019-12-27T18:11:19.117Z",
  "status": "approved"
}
```

Here `status` is `"approved"` and `period` is `"daily"`. The `resolution` field is an object with a `type` of `"decision"`, not a bare string, and both `created_at` and `resolved_at` are timestamp strings. These are example values; a request can also be `pending`.